Network management, real-time decisioning for revenue growth, and retention were the three areas where one US cable provider applied machine learning after an earlier focus on data, marketing and sales science, and return on investment. The company was Cox Communications, and the account comes from its president, Mark Greatrex, who told Anthropic that this sequence "built the capability to embrace AI early."